The direct editing tools in Claude Design let a user rearrange, delete, edit text, resize, and change colors by hand. Direct edits use no tokens. Nate Parrott, a product designer at Anthropic, recommends in his July 24, 2026 article using these tools for final touches instead of prompting Claude for them, advice he sums up as "Make the last mile manual." He adds that small calls like sizing and alignment are better eyeballed anyway.